Two IDs are needed to add a workspace to a telemetry destination's list in the Claude API: one beginning with `tdst_` for the destination and one beginning with `wrkspc_` for the workspace being added. Each is passed as a string in the URL path. The `tdst_...` value fills `destination_id` and the `wrkspc_...` value fills `workspace_id`, the two path parameters of the beta Add a Telemetry Destination Workspace endpoint.